**Q: For Zoom's account-wide TSP information, as opposed to one user's TSP account, the scopes always end in `:admin` or `:master`, correct?**

Correct, going by the granular OAuth scopes reference that ships in the partner-built Zoom plugin in anthropics/knowledge-work-plugins. It lists two account-level TSP endpoints, and neither has an unsuffixed scope. "Get account's TSP information" takes `tsp:read:tsp:admin` or `tsp:read:tsp:master`. "Update an account's TSP information" takes `tsp:update:tsp:admin` or `tsp:update:tsp:master`. The resource name at this level is simply `tsp`. Endpoints for a user's TSP account use `tsp_account` instead and do include a plain form, such as `tsp:read:tsp_account`.